**`IClosedCaptionController::SetMeetingSpokenLanguage(int)`**

`SetMeetingSpokenLanguage(int)` sets the spoken language of a meeting in the Zoom Meeting SDK for Windows. It belongs to `IClosedCaptionController`, the interface for captions and live transcription, and its argument is a numeric language ID in which 0 stands for English. For the complete set of options, the Zoom plugin's example in anthropics/knowledge-work-plugins says to use `GetAvailableSpokenLanguageList()`.

```cpp
// Set spoken language (0 = English)
// Use GetAvailableSpokenLanguageList() to get all options
err = g_captionController->SetMeetingSpokenLanguage(0);
if (err != SDKERR_SUCCESS) {
    std::cerr << "Failed to set spoken language: " << err << std::endl;
}
```